The `read:compliance_review_cases` scope, used with the beta Safety Cases API on Claude Platform, lists and reads two kinds of record: Safety Cases and Safety Notices. Neither kind ever holds the prompt or the response of a message. A caller that needs to read a flagged message takes a further step and gets an access token for that purpose.